`asyncio.create_task`, a detached promise and a goroutine off `context.Background()` are the per-language ways to background the queue drain in a webhook-woken Claude Managed Agents self-hosted worker. They apply to Python, TypeScript and Go respectively. The drain is the loop that claims and services queued work items. Python carries one extra caution: hold on to the returned task object if your web framework may garbage-collect it.

```python
task = asyncio.create_task(drain())  # store this reference
```